Looking over Terraform output, a DevOps engineer at a media company sees that the field describing how Claude joins conversations is null for every Slack workspace. She suspects a bug, because she knows some channels have it configured.

The null is correct. The Claude Tag `reply_mode` setting controls how Claude takes part in a channel, and its options are `always_awake`, `automatic`, `mention_only` and `thread`. Only a channel stores one, and no settings level passes one on, so neither a workspace nor the organization's Slack defaults hands a reply mode down to channels.

The `anthropic_beta_claude_tag_slack_workspaces` data source in the Anthropic Terraform provider (public beta) returns workspaces, so `reply_mode` under `settings` is always null there. This sets it apart from settings such as `enabled` or `model`, where the nearest level that sets a value decides. The modes her teams chose are stored on the individual channels.